Context and synchronous output limits do not separate Claude Haiku 5.5, Claude Sonnet 5.6, Claude Opus 5.6, and Claude Fable 5.2, since each has 1M and 128K tokens respectively. Thinking does. Adaptive thinking, sized by the model and steered by effort, is always on for Sonnet 5.6, Opus 5.6, and Fable 5.2, a label Haiku 5.5 does not carry. Three of the four default to `medium` effort on the Claude API; the one defaulting to `high` is Claude Fable 5.2.